**Dividing work between checks and a judge**

For a Claude coding agent, the environment it changed holds the answer, and programmatic checks score that. A language model handed the transcript would be assessing the agent's account of its work instead of the work. Some qualities still escape code: how readable the change is, whether the diff is as small as it could be, how good the PR description is. For these matters of taste, and only for them, an eval layers on a rubric or pairwise LLM judge.